**Thinking type to primary scaffold: chronology, sources, geography, civics**

The social studies reference of Anthropic's `k12-lesson-differentiation` skill maps each type of disciplinary thinking to a primary scaffold, the main support placed on a task. Four of its pairings are these:

| Thinking type | Primary scaffold |
|---|---|
| Chronological reasoning / sequence | Annotated timeline or cause-effect chain organizer |
| Primary source analysis | Guided annotation frame (SOAPS or HAPP) |
| Geographic / spatial reasoning | Labeled map with structured guiding questions |
| Civic argument / claim-based reasoning | CER (Claim-Evidence-Reasoning) frame |